**Add-in deletion is a client-only action**

Claude for Microsoft 365 and the Claude add-ins for Google Docs, Google Sheets, and Google Slides let a user delete a conversation, but the deletion happens only on the client. The Compliance API (Claude Enterprise) treats these conversations as local sessions and shows no sign of it. Local session objects have no `deleted_at` field, and the session remains in `GET /v1/compliance/apps/sessions/local` results until retention removes it.